**What a browser scroll call has to specify**

To scroll a page through the browser toolset of the Claude platform's beta Messages API, a call must say which way to move and where to act. The direction goes in `scroll_direction`, limited to `"left"`, `"right"`, `"up"` and `"down"`, and the place goes in `target`. How far to scroll (`scroll_amount`) and which tab to use (`tab_id`) can be left out.

```json
{
  "scroll_direction": "right",
  "target": {"type": "coordinate", "x": 640, "y": 360},
  "scroll_amount": 2
}
```

These four fields make up `BetaBrowserScrollInput`, the input of the `scroll` action.